# Naming a Claude Code plugin marketplace

A Claude Code plugin marketplace is defined by a file called `marketplace.json`, which holds the marketplace's name, its owner, and one entry per plugin. The command `claude plugin validate <path>` checks that file and labels each marketplace-level problem as an Error or a Warning. Many of its checks concern the top-level `name`.

The basic shape rules all produce Errors. An empty name prints `Marketplace must have a name`. Spaces are not allowed, and the message recommends kebab-case such as "my-marketplace". The name can't be `.`, and it can't contain `/`, `\`, or a `..` sequence. Control characters, such as an escape or a newline, and Unicode bidirectional-formatting characters are Errors too, both in the marketplace name and in a plugin entry's name. The owner needs a name as well: an empty `owner.name` prints `Author name cannot be empty`.

Some names are well formed but unavailable. A name that impersonates an official Anthropic/Claude marketplace is an Error. So are `inline`, which belongs to `--plugin-dir` session plugins, and `builtin`, `skills-dir`, `synced`, and `claude-plugin-test`.

The marketplace name also forms the second half of every plugin id, written `plugin@marketplace`. Both halves must begin with a letter or digit and may contain only a-z, A-Z, digits, `.`, `_`, and `-`. Claude Code cannot install plugins from a marketplace whose name breaks this rule, and the Error tells you to change the `name`.

Claude Desktop has limits of its own. It accepts letters, digits, `.`, `_`, and `-`, requires an alphanumeric first character, allows at most 128 characters, and reserves the marketplace names `org`, `org-provisioned`, and `unknown`. The validator reports these only as Warnings, although Claude Desktop rejects a marketplace with such a name and drops a plugin entry whose name it doesn't accept.